A product manager at a fitness-coaching company is planning live classes for a website, an iPhone app, an Android app and a desktop program. Before estimating the work, he asks whether each platform offers the same ways to show a call.

They differ, according to the Embed Meetings guide in the Zoom plugin, found in Anthropic's knowledge-work-plugins repository on GitHub. The guide covers the Zoom Meeting SDK, which embeds complete Zoom meetings in an application, and lists these options:

| Platform | View Options |
|---|---|
| Web | Component View, Client View |
| iOS | Native SDK |
| Android | Native SDK |
| Desktop | Native SDK |

Only the web team has two views to choose between: Component View, with extractable, customizable UI elements, or Client View, a full-page Zoom meeting experience. The iOS, Android and desktop teams each work with a Native SDK.